The `Beta` prefix marks result classes on the Claude Java SDK's beta path for Message Batches, `client.beta().messages().batches()`. A Message Batch groups Messages API requests for asynchronous processing. On this path `MessageBatch` becomes `BetaMessageBatch`, and `MessageBatchIndividualResponse`, which holds one request's result, becomes `BetaMessageBatchIndividualResponse`. Params classes are the exception: `BatchCreateParams` keeps its plain name and is imported from `com.anthropic.models.beta.messages.batches`.

```java
BetaMessageBatch batch = client.beta().messages().batches().create(params);
```